**Can I call my Skill `Claude_Report_Helper` in SKILL.md?**

That name breaks the rules for custom Agent Skills on the Claude API. The `name` field in the YAML frontmatter of `SKILL.md` accepts only lowercase letters, numbers and hyphens, which rules out your capitals and underscores. The words `anthropic` and `claude` are reserved and can't be used. XML tags are disallowed as well, and the length limit is 64 characters. A compliant alternative looks like this:

```yaml
---
name: report-helper
description: Builds weekly sales reports from spreadsheet data.
---
```